**Q: I'm fairly new to Python. I was told to "alias httpx" in my app for `anthropic` SDK 1.x. What do I type, and where does it go?**

Open your application's entry point, meaning the file where the program starts, and make these its very first lines:

```python
import httpx2

httpx2.alias_httpx()

import httpx  # now the httpx2 module: httpx.Client is httpx2.Client
```

The `anthropic` Python SDK 1.x uses `httpx2`, a maintained fork of the `httpx` HTTP library. Once the alias call has run, `import httpx` anywhere in the process yields the `httpx2` module. Put your other imports below the call: if `httpx` or `httpcore` has been imported already, the call raises `RuntimeError`. Use this pattern in applications only, never in a library's import path.